Advisor consultation threads do not count toward the cap of 25 child threads that a Claude Managed Agents (beta) session can have at a time. Two other kinds are outside it as well. One is the primary thread, which is the session-level event stream. The other is the set of threads that a workflow run creates. Other child threads count, even while idle, until they are archived.